# Choosing an MCP transport

Revision 2026-07-28 of the Model Context Protocol (MCP) offers two standard transports, stdio and Streamable HTTP, and leaves room for custom ones. A transport is the binding that frames and delivers messages. Three questions usually settle the choice.

**Does the client launch the server as a subprocess?**
Then stdio fits. It sends newline-delimited messages across the standard streams of the subprocess that the client started.

**Is the server reached over HTTP?**
Streamable HTTP is the standard transport for that case.

**Does neither channel suit the need?**
Clients and servers **MAY** implement a custom transport. MCP is not tied to a particular channel; the one condition is that the channel supports message exchange in both directions. What to build depends on the kind of channel:

- *A reliable bidirectional byte stream, such as TCP or a Unix domain socket.* The custom transport **SHOULD** adopt stdio's framing and avoid defining a fresh one. Apart from its process-lifecycle rules, which are specific to standard streams, stdio amounts to newline-delimited JSON-RPC over a byte stream.
- *A channel that moves messages one way only.* It doesn't meet the condition of bidirectional exchange.

## What the choice changes for cancellation

The transport decides how a client abandons a request that is still in flight:

| Transport | Client action |
|---|---|
| stdio | Send a `notifications/cancelled` notification |
| Streamable HTTP | Close the request's response stream |

Only the signal differs. The protocol-level rules for cancellation are shared by every transport, so they are not a factor in the decision.